An orchestra's program-notes agent already reaches its model through the venue's relay, set up from a sample with `url`, `format`, `model_map`, and `credentials`. When the relay's operators raise questions about headers and streaming, the developer assumes those few keys are all the server offers and starts sketching a small wrapper service.

Before building it, the developer should look further. The gateway samples for a self-hosted Claude Managed Agents server, whether for `anthropic-messages`, `bedrock-invoke`, or `vertex-raw-predict`, don't show every option. The gateway has other settings, such as `streaming`, and the server also has an `inference.headers` setting. The server's configuration reference lists them.

One header question is already covered by the samples: `send_as` in the `credentials` block names the header that carries the gateway's key, and without it the server sends `Authorization: Bearer <key>`.